**Adding a tool, removing one, redefining one mid-conversation: is that three different beta headers?**

One header covers them: `inline-tools-2026-09-15`, in beta on the Claude API since September 22, 2026. With it, a `tool_addition` block inside a mid-conversation system message (a system message placed partway through the conversation) could carry a tool's full definition in its `tool` field:

```
tool: {"type": "tool_definition", "definition": {...}}
```

A full definition lets you introduce a new tool, change a tool's schema, or move a server tool to a newer version. Adding and removing tools by reference falls under the same header. Because the definition travels in the message, the request's `tools` parameter stays unedited and the prompt cache isn't invalidated.